Halfway through his first script, Viktor, a warehouse analyst, stalls. He knows that the Anthropic Python SDK expects a list holding the conversation, and he has written his question as a bare string inside the brackets. He isn't sure that this is the right shape.

Each entry in the `messages` list passed to `client.messages.create()` is a Python dictionary with two keys. The `role` key says who is speaking: `"user"` for human-written content sent to Claude, or `"assistant"` for a response that Claude generated. The `content` key holds the actual text. Viktor wraps his question accordingly:

```python
from anthropic import Anthropic

client = Anthropic()
message = client.messages.create(
    model="claude-haiku-4-5",
    max_tokens=1000,
    messages=[
        {"role": "user", "content": "Explain safety stock in one sentence."}
    ]
)
```

His question is written by a human, so its role is `"user"`.